`anthropic-java-detekt-rules` is a module in the anthropics/anthropic-sdk-java GitHub repository, home of the Anthropic SDK for Java. It holds custom rules for detekt, the lint tool that the repository runs over its code. These rules encode the Java SDK house style, specifically the "Kotlin source, Java callers" interop conventions. The module exists because built-in detekt rules can't express those conventions.